**"Get project document content" (Claude Compliance API)**

"Get project document content" is the Claude Compliance API endpoint that returns detailed information for one specific project document. It is called with `GET`, and the document's identifier fills the `{document_id}` path segment:

```
GET /v1/compliance/apps/projects/documents/{document_id}
```

The detailed information includes the document's text content. That sets this endpoint apart from its sibling ending in `/metadata`, which leaves out the content body.